**Q: Am I right that files Claude reads in Claude Code use up the context window too, and it's not only my messages?**

Yes. The context window is everything the model can see at once when it generates its next response. Anthropic's April 15, 2026 guide to Claude Code session management lists its contents as the system prompt, the conversation so far, each tool call together with its output, and every file that has been read. A file Claude opened earlier in the session occupies the window alongside what you typed. The same guide gives the size of the Claude Code context window as one million tokens.